**We have our own automation workflow on Windows. Are we stuck with the Windows-MCP tools exactly as they ship?**

You are not, going by the Claude marketplace listing for Windows-MCP. Among the key features of this MCP server for the Windows operating system is one titled "Customizable & Extendable". The listing says the tools can be easily adapted or extended, and it gives two purposes for doing so: fitting custom automation workflows and fitting AI integrations. "Easily" is the listing's own word for the effort involved. The project is also open-source, with its full source code offered under the MIT license.